**When the program on the callback port has to stay**

Sometimes the process behind Claude Code's `OAuth callback port <port> is already in use` error can't be stopped, because it needs that port for good. The way around it has three steps. Register another redirect URI with the remote MCP server, tell Claude Code the port in that URI, and repeat the OAuth sign-in, for instance by selecting the server in `/mcp`. The port is set with either the `MCP_OAUTH_CALLBACK_PORT` variable or `--callback-port`, depending on which one your setup uses.